**What's a "dream" in Claude Managed Agents? I saw the word in a changelog and have no idea whether I can use it.**

A dream is a cleanup and synthesis pass over agent memory. It takes two inputs, an existing memory store and past session transcripts, and produces a reorganized output memory store. In that output, duplicates are merged, stale entries are replaced, and new insights are surfaced.

Dreams became available for Claude Managed Agents on May 6, 2026 as a research preview, with two conditions. Access was by request, through the form at https://claude.com/form/claude-managed-agents. The dream endpoints were also gated by a dedicated beta header, `dreaming-2026-04-21`, which is a different value from the standard `managed-agents-2026-04-01` header for Claude Managed Agents.